**Two progress lines, one slot in the message**

While Claude was busy responding, a long test job logged two updates. Giving each its own `tool_result` would put two results for one call into a single `user` message, which async tools on the Claude Messages API don't allow. Concatenate the texts with a line break and copy the `status` from the more recent update. This applies to late outputs only. Keep them out of the first running result that made the call async. The outcome is one joined late result:

```json
{
  "type": "tool_result",
  "tool_use_id": "toolu_01",
  "content": "Job 12: 120 of 228 tests done so far.\nJob 12: 200 of 228 tests done so far.",
  "status": "running"
}
```